Marisol runs a small landscaping business and uses Claude on her phone between job sites. A friend showed her a long, cited answer that Claude had assembled from many searches, and she wants the same thing for comparing irrigation suppliers. She is unsure whether her account and her phone qualify.

What her friend used is Research, the Claude feature that runs a series of searches and returns a thorough answer with citations. Research is available on the paid Claude plans: Pro, Max, Team and Enterprise. Marisol needs to be on one of those four plans to use it.

Her phone is no obstacle. Research works in Claude Mobile, and also in Claude on the web and Claude Desktop, so she can use it in the truck or at her office computer. Web search has to be turned on for it to function.